**Claude's image resolution tiers**

Claude models belong to one of two resolution tiers, and each tier caps both the length of an image's sides and its cost in visual tokens (one token per 28×28-pixel patch). The standard resolution tier permits no side longer than 1568 pixels and no more than 1568 visual tokens per image. The high-resolution tier, which includes models such as claude-fable-5 and claude-sonnet-5, raises those ceilings to 2576 pixels per side and 4784 visual tokens.